`telemetry` is a built-in Claude Code mod, a plugin built on a hooks module. It hooks the two events of `$.telemetry`, which are `log` and `mark`, and where the engine has no such noun on `$`, it adds one in the `engine.create` fold. Through it a built-in or official plugin can record an event as a first-party analytics row, and rows are sent in batches. Rows and marks from other installed plugins are refused. Wherever Claude Code's analytics are off, the mod sends nothing.